### Porting Claude Tag credential code from Java to PHP, C# or Go

*Our Java service reads `bundleId` from Claude Tag credentials. Can the PHP rewrite keep the same names, since both are camelCase?*

Mostly, but the ID fields differ. Java and PHP share `displayName`, `allowedHosts`, `pathPrefixes`, `readOnly` and `lastUsedAt`. C# and Go use PascalCase, such as `DisplayName`, `AllowedHosts`, `Auth` and `ID`. The two ID fields are spelled like this:

| API field | Java | PHP | C#, Go |
| --- | --- | --- | --- |
| `bundle_id` | `bundleId` | `bundleID` | `BundleID` |
| `bundle_credential_id` | `bundleCredentialId` | `bundleCredentialID` | `BundleCredentialID` |

The second one holds the ID returned when you delete a Bundle credential. The Claude Tag API is a beta, open only to Claude Enterprise organizations.